# Two engineers discuss trimming a conversation

Priya and Tom maintain an agent on the Claude Messages API. Its `transcode_video` tool uses async tools: the application first answers a call with a `tool_result` whose `status` is `"running"`, then sends late results, which are later blocks for the same call.

**Tom:** The history is getting long. Can I delete old transcode calls from `messages`?

**Priya:** Not one that is still running. That call stays, along with every result sent for it.

**Tom:** And after it has ended?

**Priya:** Look at what remains. As long as `messages` holds a later result of that call, the call and its first result have to be there too.

**Tom:** We're also retiring the tool. I planned to drop it from `tools`.

**Priya:** In a conversation where one of its calls went async, that gets a 400 error. The definition goes in every later request of that conversation, even once the call is over.

**Tom:** Then how do I keep Claude from using it?

**Priya:** For a custom tool, keep the definition and add a `tool_removal` block to withdraw it. That belongs to mid-conversation tool changes, which are in beta.

**Tom:** What if the model we run doesn't have those?

**Priya:** The definition still stays, and the application turns down each new call with a `failed` result that says the tool is gone:

```json
{
  "type": "tool_result",
  "tool_use_id": "toolu_09",
  "content": "transcode_video is no longer available.",
  "status": "failed"
}
```

**Priya:** Leave `is_error` off that block, because it can't appear together with `status`. The `content` of a `failed` result must also be nonempty text.